**Q: IP renewals and maintenance fees in Claude for Legal: is that a command or a scheduled job?**

There is one of each in the `ip-legal` plugin. The IP Portfolio Tracker is run by command and covers registrations, renewals, maintenance fees and use declarations:

```
/ip-legal:portfolio
```

The IP Renewal Watcher is the scheduled agent. It produces a deadline report from the IP portfolio register. It is distinct from the similarly named Renewal Watcher in the `commercial-legal` plugin, which scans the contract register for cancel-by and renewal deadlines. Anthropic describes every output of the Claude for Legal plugins as a draft for attorney review.